One optional listener on a self-hosted Claude Managed Agents server deserves tight network limits: it returns stored credential values, uses plain HTTP, and by default accepts connections on all interfaces. Callers must present the gateway's key. If you deploy with the Compose stack or the server Helm chart, access is already narrowed to the gateway. With any other deployment method, narrowing it is your job. The listener in question, off by default, serves the egress gateway (the optional proxy from sandboxes to the internet) on port 8410.